Dialogue for the villagers in an indie game comes from a Rust build tool that calls Claude on AWS. The studio plans to move to Claude Opus 5.6, and the pull request edits the model name and nothing else. The client is still created this way:

```rust
let client = anthropic::platforms::bedrock_mantle::ClientBuilder::from_env()
    .region("us-east-1")
    .build()?;
```

The module has to change as well. On Amazon Bedrock, Claude Opus 5.6 is available on `bedrock-runtime` only, and in the Claude API Rust SDK (beta) such models need the `bedrock` module of `anthropic::platforms`, not `bedrock_mantle`. The setup for the `bedrock` client is shown in the crate's source at `src/platforms/bedrock/mod.rs`. To keep using the default AWS credentials, the tool should begin from that module's `Client::from_env()` or `ClientBuilder::from_env()`, because `Client::builder()` searches for no credentials at all.